**Billing for a custom `repo/<name>` classifier in Claude Approvals**

A custom Claude Approvals classifier, named `repo/<name>` in rules, is billed for each run, by tokens, to your organization's usage credits. That includes runs in observe mode, runs under `advisory`, and runs that end with no answer. After an error, Approvals can start the run again by itself, more than once, and every one of those runs is billed. Claude Approvals is in public beta for Team and Enterprise plans.